**Q: I spend my whole day in Claude Code. Can I deal with a Claude Security vulnerability there, start to finish, or do I have to keep flipping back to the browser to close it out?**

You can do it in one place with the Claude Security connector. It lets an engineer pull up a finding in Claude or Claude Code, fix it, and resolve it in the same session. In your case, you would bring the finding into your Claude Code session, make the change, and resolve the finding before you leave. The connector works from Claude as well as Claude Code. Claude Security is the Claude.ai capability that continuously scans codebases for vulnerabilities and tracks each finding until it is fixed. It is in beta for Claude Enterprise accounts.